To answer the requests that a server has listed in a task's `inputRequests`, an MCP client sends two things: the task's string identifier and a keyed set of responses. Each response key MUST match a request key that is still outstanding, and the responses follow the Multi Round-Trip Requests shape.

```typescript
params: {
  taskId: string;
  inputResponses: InputResponses;
};
```

These are the parameters of `tasks/update`, a JSON-RPC method defined by the Model Context Protocol Tasks Extension proposal SEP-2663 (2026-04-27). The proposal shows the design at acceptance, so the current specification should be consulted for anything changed since.